Organizations running Claude Desktop as a third-party (3P) deployment gained support for more models on 2026-06-09, when version v1.11847.5 shipped. One of the two additions depended on the organization having access, and that one was Mythos. The other addition in that version was the Fable model family.